Before checking any customer's eligibility or dividing traffic among workspaces, an organization on the Claude API accepts terms covering its end customers' traffic. The eligibility check and the workspace split follow that acceptance. This order holds for organizations that offer their end customers, meaning customers who reach Claude through their product, zero data retention (ZDR) in promptable offerings on certain models. It forms the ZDR step, the third in setting up user profiles.